# Questions and answers: Anthropic SDKs for Go, Ruby and PHP backends

**Our services aren't in Python. Is there an Anthropic SDK for us?**
Client SDKs for the Claude API exist for Go, Ruby, PHP, Java, C#, TypeScript and Python. Rust has one as well, in beta.

**What do the SDKs handle for us?**
Streaming, retries and error handling come built in.

**How does a Go service call Claude Opus 5.6?**
Fetch the module with `go get github.com/anthropics/anthropic-sdk-go/v2`. Text is wrapped in a text block, which goes inside a user message. Check the returned error before reading `message.Content`.

```go
client := anthropic.NewClient()
message, err := client.Messages.New(context.TODO(), anthropic.MessageNewParams{
	Model:     anthropic.ModelClaudeOpus5_6,
	MaxTokens: 1024,
	Messages: []anthropic.MessageParam{
		anthropic.NewUserMessage(anthropic.NewTextBlock("Hello, Claude")),
	},
})
if err != nil {
	log.Fatal(err)
}
fmt.Println(message.Content)
```

**What is the Ruby equivalent?**
Run `bundle add anthropic`, load the gem with `require "anthropic"`, and build the client with `Anthropic::Client.new`. Claude's reply is in `message.content`.

```ruby
require "anthropic"

client = Anthropic::Client.new
message = client.messages.create(
  model: Anthropic::Model::CLAUDE_OPUS_5_6,
  max_tokens: 1024,
  messages: [{ role: "user", content: "Hello, Claude" }]
)
```

**Which Composer command sets up PHP?**
Use `composer require "anthropic-ai/sdk" "guzzlehttp/guzzle:^7"`. After importing the client and model classes, send the request and read `$message->content`.

```php
<?php

require 'vendor/autoload.php';

use Anthropic\Client;
use Anthropic\Messages\Model;

$client = new Client();
$message = $client->messages->create(
    model: Model::CLAUDE_OPUS_5_6,
    maxTokens: 1024,
    messages: [['role' => 'user', 'content' => 'Hello, Claude']],
);
```

**Is the token parameter spelled the same everywhere?**
No. Go writes `MaxTokens`, Ruby writes `max_tokens`, and PHP writes `maxTokens`.